**Why long-running agents need the memory tool**

An AI agent built on the Claude API can work on one task for hours, and compaction is one way to manage its conversation. Compaction replaces the agent's older messages with a summary that Claude writes. The summary preserves the gist of the work, but it can omit a detail that matters later, such as a rule the agent was given at the very start.

The memory tool addresses this gap. It lets Claude save notes in files, and because those files sit outside the conversation, a compaction does not touch them. A rule saved as a note remains readable after the message that stated it has been summarized away.

The tool performs no storage of its own. Claude asks to use it by sending one of six commands: `create`, `view`, `str_replace`, `insert`, `delete` or `rename`. The developer's code carries out the command and returns the result to Claude. In this respect the memory tool works like a tool that the developer defines.

Each note has a name in the form of a path, for example `/memories/rules.md`. The path is a label and does not describe a real place. The developer chooses where the note is actually kept, which could be a folder on disk or a database.

Notes help only when they are read. Whenever the memory tool is in a request's tools list, the API adds text to Claude's system prompt that begins with this line:

```text
IMPORTANT: ALWAYS VIEW YOUR MEMORY DIRECTORY BEFORE DOING ANYTHING ELSE.
```

The same added text tells Claude to record its progress in memory as the task proceeds, because its context window might be reset at any moment.